`thinking={"type": "adaptive", "display": "summarized"}` asks the Claude Messages API for a readable summary in every thinking block. The `display` key belongs inside the `thinking` object, next to `type`. Summaries help with debugging a prompt and with showing users Claude's reasoning. In the Python SDK, a block whose `block.type` is `"thinking"` exposes the summary as `block.thinking`, while a `"text"` block exposes the answer as `block.text`. This request uses Claude Opus 5.6:

```python
import anthropic

client = anthropic.Anthropic()

response = client.messages.create(
    model="claude-opus-5-6",
    max_tokens=16000,
    thinking={"type": "adaptive", "display": "summarized"},
    messages=[{"role": "user", "content": "Is 1,001 a prime number?"}],
)

for block in response.content:
    match block.type:
        case "thinking":
            print(f"Thinking: {block.thinking}\n")
        case "text":
            print(f"Answer: {block.text}")
```